`BedrockAgentCreateParams` is the SDK parameter type for creating an agent with Claude Managed Agents on Amazon Bedrock (beta). C# names it `Anthropic.Models.Beta.Bedrock.Agents.BedrockAgentCreateParams`, Java names it `com.anthropic.models.beta.bedrock.agents.BedrockAgentCreateParams`, and Go names it `anthropic.BetaBedrockAgentNewParams`. It is one of the parameter types that the Bedrock resources have as their own, and these types show the fields of each request.